Errors in multistep calculations can follow from asking for a direct answer, and the model with this risk is Claude Sonnet 5.6. A developer who wants that model to spend less on adaptive thinking has a different route. The Claude Sonnet 5.6 prompting guide supplies system prompt text for reducing thinking, and the conversation should start with it.